**`mount_as` sets only the starting mode**

`mount_as` on an `s3_mount` resource picks the mode, `read_write` or `read_only`, in which an S3 folder is mounted when a Claude Managed Agents sandbox on Amazon Bedrock (beta API) starts. It is only the starting mode. Code in the sandbox may be able to mount the folder again in the other mode, and it can call S3 directly as the execution role of the sandbox that `environment_id` names. That role is not the one in `execution_identity`. To keep a folder read-only, give the sandbox's execution role no write access to it.